**Questions and Answers About Markifact's Keyword Research Plugin for Claude**

*What is it, and where is it listed?*
The plugin's name is Keyword Research by Markifact, and it appears among the plugins in the Claude marketplace. It lets users research keywords in Claude.

*What component retrieves the data?*
Markifact's Keyword Research MCP does. An MCP (Model Context Protocol) connection gives Claude access to an external tool or data service.

*Which data providers does it draw on?*
The marketplace listing names five: Google Ads Keyword Planner, Microsoft Ads, Semrush, Ahrefs and DataForSEO. It joins them with "or", presenting them as alternative places from which the keyword data can come.

*What does it pull from those providers?*
It retrieves search volume, CPC (cost per click), difficulty and intent, along with keyword ideas.

*Does it offer anything beyond those metrics?*
Yes. The listing says that the MCP adds Google Trends and live search results.

*Can it be used to study competitors?*
It can. Markifact's Keyword Research MCP finds the keywords that competitors rank and bid on, so it covers both the terms where a competitor appears in rankings and the terms on which it places bids.